The `Setup` event in Claude Code accepts one handler type. Although hooks in general can be shell commands, HTTP endpoints, MCP tool calls, LLM prompts, or subagents, only hooks with `type: "command"` run on `Setup`. A hook declared with `type: "mcp_tool"` on this event is always skipped, so write `Setup` logic as a shell command.

```json
"type": "command"
```